**Questions and answers about the Square plugin's tools and scope**

*How many tools does the Square plugin list?*
Three. Its entry in the Claude marketplace shows them under the heading "Tools":

```
get_service_info
get_type_info
make_api_request
```

*Is there a separately named tool for each business task?*
No. None of the three names mentions payments, inventory, or customers. Two begin with `get_` (`get_service_info` and `get_type_info`), and the third is `make_api_request`. The tasks that the listing advertises outnumber the tools that it names.

*Which tasks does the listing advertise?*
According to the listing, the plugin opens Square's commerce platform so that a user can process payments, track inventory, manage customer profiles, view transaction data, and analyze sales patterns.

*What kinds of data does it cover?*
The short description at the top of the entry names transaction data, merchant data, and payment data, and says that the plugin is for searching and managing them.

*Where is the plugin found?*
Its address is claude.com/marketplace/plugins/square, where it appears as a plugin that can be added to Claude by way of the "Add to Claude" link.

*What is the quickest way to remember it?*
Pair the number three with the number five. The Square plugin lists three tools, `get_service_info`, `get_type_info`, and `make_api_request`, and its listing names five activities on Square's commerce platform, covering transactions, customer profiles, inventory, payments, and sales patterns.